**Do live sessions keep the credential settings they started with?**

*I always thought a vault's configuration was fixed for a session once attached. I want to turn off body substitution on an environment-variable credential, and several Claude Managed Agents sessions are using it right now.*

Those sessions will be affected. An update to `injection_location`, the setting that chooses whether the secret is substituted into headers or the request body, takes effect on a running session's next operation.

After you update it with `{"body": false}`, a placeholder in a request body is no longer replaced, and it isn't stripped either, so the service receives the literal placeholder string. If any active session calls an API that reads the key from the body, expect that service's authentication error. The `header` value stays unchanged, because update fields merge individually.